A backend developer at a ticketing startup sees only "403" in her logs when an internal tool fails to remove an allow-or-block entry from Claude Tag. Her tool records the status number and throws away the body, so every failure looks alike.

The detail she needs is in the body. The Delete Bundle Domain method of the beta Claude API, `DELETE /v1/organizations/claude_tag/bundles/{bundle_id}/domains/{domain_id}`, removes such an entry, called a Bundle Domain, and puts its specific error code in `error.details.error_code` of the response body. The status alone is ambiguous: `api_key_scope_missing` and `claude_tag_writes_not_enabled`, for example, both arrive as HTTP 403. She should log that field next to the status. Her tool also needs a fallback branch, because this method, like any other, can return the general Claude API HTTP errors as well.